An agency resells a podcast show-notes agent and passes model costs on to each client. Its metering script reads one output number per response. For long episodes the agent compacts its history, consults an advisor, and now and then falls back after a first attempt, and the agency suspects that this work goes unmetered.

It does, as long as the script reads only the top-level counts. In a Claude API response, both `usage.output_tokens` and `usage.output_tokens_details.thinking_tokens` leave out three kinds of model call: compaction summaries, advisor calls, and attempts made before a server-side fallback. Their usage is reported as entries in `usage.iterations`, so the script has to read those entries too. One limit applies to the client report: the entries have no thinking count of their own, so the response doesn't say how much of those calls was thinking.